Rerunning test cases after a revision includes baseline runs, so something has to serve as the point of comparison. When the user arrived with an existing skill, two choices are open, the version they originally brought or the previous iteration, and Claude picks between them by judgment. When the skill is being created from scratch there is no choice: the comparison is with no skill at all, labeled `without_skill`, in every iteration. These rules are part of the iteration loop in skill-creator, a skill in Anthropic's claude-plugins-official GitHub repository.